Half of Henrik's development team uses one AI coding tool and the other half prefers a different one. He maintains two versions of the team's code review guidelines, one for each tool, and they keep falling out of step.

Agent Skills offer cross-product reuse, which removes the duplication. A skill is built once and can be used across any skills-compatible agent, and a large number of AI tools and agentic clients support the format.

Henrik writes the guidelines a single time as a skill, meaning a folder with a `SKILL.md` file that holds a `name`, a `description` and the review instructions. The condition is that each tool must be skills-compatible, so he first confirms that both of his team's tools support Agent Skills. The Agent Skills Client Showcase presents some of the supporting tools.